**tres-tx-story: missing transactions and failed authentication**

The tres-tx-story skill, which belongs to the TRES Finance plugin for Claude Code and analyzes a blockchain transaction by its hash, includes error handling for lookup and authentication problems. When the transaction is not found, Claude is to tell the user that the hash wasn't found in TRES and ask whether they want to check the hash or try a different one. On an authentication failure, Claude is to tell the user to check the TRES connection and re-authenticate.